**I entered our company IdP in the Inspector's Client Settings. Doesn't that switch every server over to it?**

No, it only makes the identity provider (IdP) available. The **Enterprise-Managed Authorization** part of Client Settings in the MCP Inspector web client holds three fields describing the enterprise IdP: **Issuer**, **IdP Client ID** and **IdP Client Secret**. You enter them once for the whole install, and each server then opts in separately from its own OAuth Settings, found in Server Settings. When a server has **Enterprise-managed authorization** turned on there, its connection goes through that IdP instead of an interactive login. The issuer and client ID are saved to `client.json`, while the client secret is kept in the secret store.